DeepResearch Bench II cost-per-task figures from Anthropic count one thing: the Claude model's own tokens, valued at list prices. The token counts come from the usage records of the attempts. The agent worked with search and fetch tools hosted by the evaluation harness, and those tools added no charges to the totals. Search volume ranged from 12 to 33 searches per task, with refused attempts counted.